**Values of `processing_status` and where to see them**

`processing_status` is the Message Batch field that names the current processing stage in the Claude Message Batches API. A new batch shows `in_progress`. The value becomes `ended` once all requests in the batch have finished processing, and at that point results are ready. You can follow the state in the Console at https://platform.claude.com/workspaces/default/messages/batches or by calling the retrieval endpoint, `messages/batches/retrieve`.